**Running a pilot with one department**

An architecture practice wants only its design team to link their work mail and files to Claude for the first month. The current plan is a note asking everyone else to wait. Malik, a Microsoft Entra administrator, can enforce the limit instead, because Claude's Microsoft 365 connector lets him choose who can connect once the tenant (the practice's organization in Microsoft Entra) has approved it.

1. In the Microsoft Entra admin center, he opens **Enterprise applications** and selects **M365 MCP Server for Claude**. If it isn't listed, he removes the application type filter.
2. Under **Users and groups**, he adds the people or groups who can connect.
3. In **Properties**, he sets **Assignment required?** to **Yes**.
4. He does the same for the connector's second app, **M365 MCP Client for Claude**, with the same people and groups.